**Q: How do I fetch one plugin by its ID from a Claude Tag bundle using the Rust SDK?**

That lookup isn't available, because the path has no individual plugin ID in it. The Anthropic Rust SDK addresses a bundle's plugins together at `/v1/organizations/claude_tag/bundles/{bundle_id}/plugins`. The beta resource `client.beta().organization().claude_tag().bundles().plugins()` has just two methods on that path: `retrieve(PluginRetrieveParams)`, which is a `GET`, and `update(PluginUpdateParams)`, which is a `POST`. Either one returns `BetaClaudeTagBundlePlugins` (note the plural) when awaited. You won't find `create`, `list` or `delete` here.

```rust
// params: PluginRetrieveParams
client.beta().organization().claude_tag().bundles().plugins().retrieve(params).await
```